`code_execution_20250825` is the earliest version of the code execution tool that Claude Haiku 5.5 accepts, and later versions are accepted as well. The older `code_execution_20250522` is Python-only. Messages API code migrating from Claude Haiku 3.5 or Claude Haiku 3 that uses the older version needs to move to an accepted one:

```text
Before: code_execution_20250522
After:  code_execution_20250825 or later
```